The token URL that Sofia's team uses in its scripts looks like `https://auth.example.com:8443/oauth2/token?realm=staff`. She plans to paste it into the Claude Tag console so that Claude can trade its short-lived identity token for an access token from their OAuth 2.0 server.

That address breaks two of the console's rules for an authorization server's **Token endpoint** field. An accepted address:

- is at most 256 characters long
- may have a path, provided the path has no spaces or special characters
- has no port number (the console drops `:443`, so that one does no harm)
- has no query, no fragment and no sign-in details

Sofia's URL has port `8443` and a query string. Her team needs to serve the endpoint at a plain address such as `https://auth.example.com/oauth2/token`, reachable from the internet over HTTPS under a domain name, and enter that instead.